Keeping analytical frameworks consistent across a portfolio of more than 200 programs has been a core challenge for one humanitarian team. Its work with Claude covers evidence summaries drawn from messy source material for donor reporting and data-driven decisions, frequently in English, Spanish, and French, along with real-time dataset processing and statistical analysis, logic models, and indicator frameworks, which define the metrics used to measure outcomes. The team is the monitoring, evaluation, and learning (MEL) group at Prosper Global, as described by Nayid Orozco.